Financial analysis and investment research are the purposes that one Claude marketplace listing gives for its market data plugin. The listing describes the plugin's data with the words "trusted" and "institutional-quality," which is how it presents its own product. The plugin in question is FMP, which covers stocks, ETFs, crypto, forex, commodities and other financial data.